**Retiring a version-one backend**

A grocery-delivery service has moved its substitution-suggestion feature to a new Claude Platform workspace (a separate project area) and wants the old one shut off, though finance still needs last year's numbers.

Archiving fits: it deactivates the workspace and retains its historical data for reporting. In the Claude Console, open the workspace's three-dot **More actions** menu and select **Archive workspace**.

The team should first confirm that nothing still calls the old workspace, because archiving is irreversible and fast. Within seconds, every Developer API key created for that workspace is archived. Keys scoped to the organization lose the ability to act in it as well, so a forgotten job that still names the old workspace would stop working. Afterward, the Admin API continues to list the workspace's keys, each marked as archived.